**Q: Can a Console Admin API key set `inference_data_privacy` on a Claude workspace once the API key exception is enabled?**

No. In the Claude Admin API, `inference_data_privacy` sets a workspace's External Storage or human review, through either of these requests:

```
POST https://api.anthropic.com/v1/organizations/workspaces
POST https://api.anthropic.com/v1/organizations/workspaces/{workspace_id}
```

A Console Admin API key can't make that change even with the exception, the Claude Console setting **Allow API keys to perform sensitive actions**, turned on. The key isn't tied to a user or service account, which rules it out. Send the request with an access token that has the `org:admin` scope. For a tool limited to API keys, use a personal key or service account key scoped to the organization, with the setting on.